The Contributor License Agreement (CLA) is the Anthropic agreement that contributors to the GitHub repository anthropics/k12-teacher-skills must sign before their contribution can be accepted. The repository holds the source code and evaluation framework for the agent skills included with Claude for Teachers. According to its CONTRIBUTING.md, a CLA bot prompts each contributor on their first pull request, and the contributor signs by replying to the bot's comment. Signing is a one-time requirement per contributor.